To see how long work takes early in the software development lifecycle, a team can time three intervals. The tracker shows the gap between a request being created and its requirements being approved. The tracker or design docs show the time from approved requirements to an approved spec. Tracker data and pull request history together cover the span from ready to build until the pull request is ready for review. Anthropic's article "The path to an AI-native SDLC" assigns these intervals to Plan, Design, and Build and test, in that order.